**Briefing: redistribution duties, termination and liability for the fonts in anthropics/skills**

*Scope.* Geist Mono, JetBrains Mono, IBM Plex Mono, Work Sans, Lora and the other fonts named in THIRD_PARTY_NOTICES.md, in Anthropic's anthropics/skills GitHub repository, are licensed under the SIL Open Font License (OFL). The file reproduces Version 1.1, which carries the date 26 February 2007. "Font Software" is the license's term for the files released under it.

*Duty when bundling.* The fonts, as originally distributed or in modified form, may be bundled, redistributed and/or sold with any software. Condition 2 attaches a requirement: each copy must contain the copyright notice and the license. A distributor can supply them as stand-alone text files, as human-readable headers, or in the appropriate machine-readable metadata fields within text or binary files, provided those fields can be easily viewed by the user.

*Consequence of a breach.* The OFL has five conditions and a one-sentence termination clause. If any condition is not met, the license becomes null and void.

*No warranty.* The disclaimer provides the Font Software "AS IS", without warranty of any kind, express or implied. The excluded warranties include, but are not limited to, merchantability, fitness for a particular purpose, and noninfringement of copyright, patent, trademark or other right.

*No liability.* The same disclaimer says that in no event shall the Copyright Holder be liable for any claim, damages or other liability arising from the use of the Font Software, the inability to use it, or other dealings in it. It names general, special, indirect, incidental and consequential damages, and applies whether the action is in contract, tort or otherwise.